Because a self-hosted worker's IAM role spans all the workspaces of its project, the line between untrusted workloads has to be drawn above the workspace level on Claude Models on Google Cloud (Anthropic managed). Consider a developer using the Claude Managed Agents beta who runs untrusted code for two different users. Giving each user a workspace in a shared project leaves both within the role's coverage. The boundary that separates them is the Google Cloud project, with one project created for each untrusted workload.